Since a Zoom OBF (On-Behalf-Of) token only works while the authorizing user is in the meeting, a Meeting SDK bot that arrives first needs retry logic, which the bot-authentication reference of the partner-built Zoom plugin (anthropics/knowledge-work-plugins) recommends. Its example treats one error as temporary: on `MEETING_FAIL_AUTHORIZED_USER_NOT_INMEETING` it runs `await sleep(3000)`, a 3-second wait, before calling `ZoomMtg.join` again. A different error is thrown straight away with no retry. The default limit is 5 attempts, set in the signature of the function:

```javascript
async function joinWithRetry(joinOptions, maxRetries = 5) {
```

That helper is named `joinWithRetry`.